**Where a zoom tool should crop from**

A zoom tool for Claude takes a rectangle in pixel coordinates and returns that region enlarged. In the Claude Cookbook pattern, the crop comes from the full-resolution original image, never from the downscaled copy that was sent to the model. The crop is then scaled up to fill the model's image budget, giving small elements enough visual tokens to be read. The Python handler receives the original to cut from, plus the size of the viewed copy to interpret coordinates:

```python
handle_zoom(originals[image_index], views[image_index].size, x1, y1, x2, y2)
```